Project instructions in a Claude project apply to each chat started there. For an NDA playbook project, a useful set reads:

"We sign as the receiving party unless I say otherwise. Review only against the positions in nda-playbook-v3.docx, and read the whole agreement, schedules included, before you report anything. If the agreement refers to a document you can't open, name it. Do not state a legal conclusion the playbook doesn't support."

Change the details, such as the file name and signing party, to match the team.